**Q: So I'm on the train with just my iPhone, and a teammate needs access to a design I made with Claude Design. I've been poking around the Claude app and can't find a way to change who can open it. Am I missing something?**

No, the option isn't available there. The Claude app for iOS and Android can't change a design's sharing settings. On mobile you can ask for a design in a conversation, view it full screen in the Artifacts tab, and edit it, but sharing changes need Claude on web or desktop. Designs start private to you. From web or desktop, click "Share" and choose who can open the design and what they can do with it.